The guideline-generation skill in Tribe AI's Brand Voice plugin for Claude Cowork tells Claude to raise open questions for any ambiguity that cannot be resolved. High Priority questions are those that block guideline completion. Every question must include an agent recommendation, so that ambiguity becomes "confirm or override" and never a dead end. The format is:

```markdown
## Open Questions for Team Discussion

### High Priority (blocks guideline completion)
1. **[Question Title]**
   - What was found: [conflicting or incomplete info]
   - Agent recommendation: [suggested resolution with reasoning]
   - Need from you: [specific decision or confirmation needed]
```